Administrators of third-party (3P) Claude Desktop deployments who wanted a tool policy narrower than a whole tool got one on 2026-08-25. A Claude Code permission rule scoped to arguments, such as `Bash(curl *)`, became valid alongside bare tool names. Argument scoping does not extend to `WebSearch` or `WebFetch`, which must be written bare, and unusable rules produce a configuration error. The setting that changed in v1.37937.0 was `builtinToolPolicy`.